Only three actions are finished in a Python prototype that lets Claude Opus 5.5 update an instrument rental shop's desktop ledger. When a request for anything else arrives, the dispatch function falls off its end and returns `None`.

In the handler pattern for the computer use tool (`computer_toolset_20260801`), an unknown or unimplemented member name raises an exception after the `match` statement finds no case:

```python
raise ValueError(f"Unknown or unimplemented member: {name}")
```

The code that calls the dispatcher, `handle_computer_action`, catches it:

```python
try:
    result["content"] = handle_computer_action(block.name, block.input)
except Exception as err:
    result["content"] = f"Error: {err}"
    result["is_error"] = True
    failed = True
```

Claude receives an error `tool_result` naming the member, and the `failed` flag causes the turn's remaining actions to be skipped. To withhold a member the environment doesn't implement, set it in the toolset entry's `configs`, for example `"zoom": { "enabled": false }`.